During a code review at a small accounting software company, Priya notices that their Model Context Protocol (MCP) server has a scheduled job that prompts the user for missing invoice details overnight, with no action from the client behind it.

SEP-2260, an MCP proposal created 2026-02-16 that reached Final status, lists three behaviors that require an alternative design. A server must change if it initiates server-to-client requests on standalone HTTP GET streams, if it sends them independently of client operations, or if background tasks invoke them. The requests concerned are `roots/list`, `sampling/createMessage` and `elicitation/create`; `ping` is exempt from the association rule. Priya's scheduled job is a background task sending an elicitation, a request for user input, so it matches the list. Asking for the details during a tool call that the client starts remains supported. The current MCP specification carries the authoritative wording.